**`subagent_type` in the Claude Agent SDK**

`subagent_type` is a field in the input of the Agent tool, the tool through which Claude starts subagents in the Claude Agent SDK. Its value identifies which subagent Claude invoked. The field appears on `tool_use` blocks named `"Agent"` (named `"Task"` in older SDK versions). TypeScript code reads it as `block.input.subagent_type`, and Python code can read it with `block.input.get('subagent_type')`.

```typescript
if (block.type === "tool_use" && (block.name === "Task" || block.name === "Agent")) {
  console.log(`Subagent invoked: ${block.input.subagent_type}`);
}
```